An epigenomics researcher has a chromatin accessibility matrix with far more than 50,000 peaks and wants it in shape for joint modeling with expression data from the same cells.

In Anthropic's bio-research plugin, the scvi-tools skill's MultiVI reference prepares ATAC data for the MultiVI model in four moves. It filters peaks with `min_cells=10`, binarizes accessibility so that any value above zero becomes 1, reduces the peak set if it is too large, and stores the result in a `counts` layer.

```python
sc.pp.filter_genes(adata_atac, min_cells=10)
adata_atac.X = (adata_atac.X > 0).astype(np.float32)

if adata_atac.n_vars > 50000:
    peak_accessibility = np.array(adata_atac.X.sum(axis=0)).flatten()
    top_peaks = np.argsort(peak_accessibility)[-50000:]
    adata_atac = adata_atac[:, top_peaks].copy()

adata_atac.layers["counts"] = adata_atac.X.copy()
```

The reduction runs only when more than 50,000 peaks remain. It ranks peaks by summed accessibility and keeps the 50,000 most accessible, so it would apply if his matrix is still that large after filtering.